A freelance consultant has run a free scan on a client's hotel page and come away with a number. The hotel's owner, who is not technical, asks what should change, and the consultant's coding partner asks what to write.

According to its Claude marketplace listing, the WebMCP Evaluator plugin gives "the build list beyond a free scan score." It reviews one public HTTPS page and produces a build plan for making the page ready for AI agents, including recommended tools to add. The listing suggests two follow-ups once the plan exists. The consultant can ask Claude to summarize the plan for the site owner, which serves the hotelier. She can also ask Claude to turn the recommended tools into WebMCP registration code, which gives her partner something to start from.